# Briefing: When an Owner Asks for "More" Content

**Subject.** How the social-content-engine skill, part of Anthropic's Small Business plugin in the anthropics/knowledge-work-plugins repository, directs Claude to handle a request for additional social content.

**Starting position.** The skill works from a standing content calendar that survives between sessions. Its calendar reference says this is what separates a content operation from a one-off campaign, and instructs Claude to extend the calendar and not rebuild it.

**What to add.** A request for "more" is answered from the themes already on the calendar, not with a newly invented content strategy. The method has three parts: look at what performed, keep the shape of it, and change the subject.

**When analytics are not connected.** Claude asks the owner which posts they liked. The skill describes the answer as a real signal that costs one question.

**How far to extend.** The calendar's horizon, or how far ahead it plans, is 30 days by default. Going to 60 or 90 days requires a dated reason from the owner; a seasonal push, a launch and a trade show are the examples given.

**How fast to post.** The skill's standing advice on frequency is to choose a cadence the owner can really sustain and then hold it. In its words, "Three good posts a week beats fourteen mediocre ones followed by a three-month silence," and it identifies that burst-then-silence habit as the pattern almost every owner arrives with.